Microsoft Foundry serves Claude Opus 5.6 through a deployment. The developer creates a Claude Opus 5.6 deployment and sends that deployment's name as the model ID. Hosting for this model is on Anthropic only. For an application whose current deployment of Claude Opus 5.5, Opus 5, Opus 4.8, Sonnet 5.6, Sonnet 5.5 or Sonnet 5 is hosted on Azure, the switch changes where prompts are processed.